**What does "Always allow" on one of my connector tools do in a Slack channel?**

Claude uses that tool without asking you. Each tool in a personal connector (a connector on your own claude.ai account, like your calendar) has a permission, and **Always allow** is one you set yourself under **Tool permissions**. In a Claude Tag channel thread, it means no prompt appears when Claude reaches for the tool. The permission covers individual tool use only. Claude still needs your go-ahead for the task itself, through **Allow** or **Allow with review** on the prompt, or through a choice you saved for future requests.